**Q: My team calls every session that runs in the cloud "Claude Code on the web," and some of us say "web session." A newer colleague says that's wrong. Who's right?**

Your colleague has the current usage. The general term in Claude Code is now cloud session. It replaces "web session," and it also replaces "Claude Code on the web" wherever that phrase stood for any cloud session. The phrase "Claude Code on the web" hasn't disappeared, but its meaning is narrower: it names only the browser surface at claude.ai/code. A surface is any place where you access Claude Code, such as the CLI, VS Code, JetBrains, Desktop or claude.ai. Say "cloud session" for the session itself, and keep "Claude Code on the web" for that browser surface.